Arjun works at a large company whose Sentry organization enforces single sign-on (SSO). He approved access in the browser, the login saved without complaint, and still his bug-fixing agent can't read any issue. He has signed in three times.

This matches a known limitation of the Sentry autofix quickstart in anthropics/claude-quickstarts. It can't read issues from an organization that rejects user-bound OAuth tokens, meaning tokens tied to the person who approved them. Organizations with enforced SSO or similar identity policies can reject such tokens on every API call, and signing in again doesn't help.

Consent completes and the credential saves, so the failure shows up later as one of:

- an `invalid` status from the probe that `sentry-login` runs
- `mcp_authentication_failed_error` on the Managed Agents session
- 403 from Sentry inside the MCP tool results